An agent that builds conference travel itineraries takes a while to finish, and its developer wants a running record in a file from the moment she sends the request. Her current script sleeps, fetches the messages, and repeats.

The `ant` CLI has a command for following a Claude Managed Agents session live. `ant beta:sessions:events stream` with `--format jsonl` writes each event to stdout as it arrives, so ordinary shell tools can display or save it:

```bash
ant beta:sessions:events stream \
  --session-id session_01JZCh78XvmxJjiXVy3oSi7K \
  --format jsonl | tee session.log
```

`--session-id` is the `id` returned by `ant beta:sessions create`. The command that her loop was calling, `ant beta:sessions:events list`, suits a different moment: reading the session's messages once the agent has replied.